An amended rule has just come out, and a policy owner at an insurer is opening her internal policies one by one, searching each for terms from the amendment to see which need editing. She suspects she is missing some.

In Claude Cowork, the `/policy-diff` skill is made for this comparison. It ships with the Regulatory Legal plugin and diffs one specific regulatory change against the indexed policy library. The skill is already structured to read the new rule against current policies and pull out two things: which policies the rule touches, and where the gaps are. The library gets indexed by another skill in the same plugin, `/cold-start-interview`. With the plugin added and the library indexed, she runs `/policy-diff` on the amendment. If her admin manages plugins, Regulatory Legal may not be available to her yet.